Keeping both an API key and an auth token in the environment can make Claude API calls fail with 401 `authentication_error`. The key wins over the token, so if the key is stale the call fails however valid the token is. (Certain older SDK majors send both headers.) Decide which credential you mean to use and unset the other variable, either `ANTHROPIC_AUTH_TOKEN` or `ANTHROPIC_API_KEY`.